Suppose you're linking an AWS account in the Verification Portal for Claude Platform, verification keeps failing with “Couldn’t verify access”, and you've ruled out every cause that the portal suggests. The remaining question goes to the people who administer AWS for your organization: are principals from outside the AWS organization prevented from assuming roles? The setting to name when you ask them is a resource control policy.